**`service_account_json_path` and `admin_email` in `oidc.google_groups`**

These two keys configure the Claude apps gateway's lookup of Google Workspace groups through the Admin SDK Directory API. `service_account_json_path` points to a service-account key file that has domain-wide delegation on the scope `https://www.googleapis.com/auth/admin.directory.group.readonly`. `admin_email` names a Workspace administrator whom the service account impersonates, because the Directory API requires a real admin subject.

```yaml
oidc:
  google_groups:
    service_account_json_path: /path/to/service-account.json
    admin_email: admin@example.com
```